The ip-legal plugin in Anthropic's claude-for-legal repository works without Anaqua, one of the IP management systems it supports. In that case the portfolio lives in `portfolio.yaml`, and the user updates the file by hand. Connecting Anaqua lets the plugin's renewal-watcher pull the portfolio register automatically. The plugin's cold-start-interview skill gives this explanation as sample wording for a user whose Anaqua connector isn't connected.